The Claude batch API delivers its results through polling, meaning that the client checks back for them after sending the batch. It has its own endpoints and its own request format. A client therefore needs three pieces of information (endpoints, request format and the polling step), and all of them are documented at `https://platform.claude.com/docs/en/build-with-claude/batch-processing.md`.